A technical artist, Renée, inherits a shader file in a project versioned with Diversion. One line looks odd, and she asks Claude Code who introduced it and what reasoning led there. Answering means reading the AI conversations that were captured when the relevant commits were made.

The Diversion plugin for Claude Code includes a component named `ask-analyst` for requests like hers. It is meant to be used whenever a user asks something that requires reading the AI conversations captured for Diversion commits. It also covers general questions about repository files that benefit from blame combined with linked-trajectory analysis, meaning tracing lines to their commits and then looking at the conversations linked to those commits. Renée's shader question fits both descriptions, since it concerns a file's history and the recorded discussion behind a commit.